**Q: I've set up a few Claude plugins before and like to know the pieces before installing. I counted six skills on the Form Creator page. Did I miss any?**

Your count matches the listing. Under "What's included", the Claude marketplace page for Form Creator, the plugin for Jotform forms and quizzes, shows six skills:

- `analyze-submissions`
- `create-form`
- `display-form`
- `edit-form`
- `list-forms`
- `list-submissions`

Four of them deal with the forms themselves: making one, showing one, changing one, and finding or listing them. The other two, `analyze-submissions` and `list-submissions`, deal with the responses a form has received, one answering questions about them and the other showing individual entries.